**Fifteen names rather than two hundred**

Sorting customers by the longest gap since their last order yields a long list crowded with annual customers who are perfectly happy and one-time buyers who were never coming back. An owner who works the top of such a list finds it worthless and stops using it. Comparing each customer's silence with that customer's own median interval between orders, then ranking by past value, gives a short list that gets called. Anthropic's Small Business plugin gives Claude this method in its review-reputation skill.